**The `bundle` object in the Claude Tag API**

Creating a bundle with the Claude Tag API (beta, Claude Enterprise plan) returns an object whose `type` is `bundle`. It has an `id`, the `display_name`, `description` and `instructions`, and the timestamps `created_at` and `updated_at`. Save the `id`, since later requests for the bundle put it in their URL.

```json
{
  "type": "bundle",
  "id": "capp_011CZkZjLP1cWxj5EtMmdgbq",
  "display_name": "Support tools",
  "description": "Billing and status lookups for the support team",
  "instructions": null,
  "created_at": "2026-12-20T17:04:11Z",
  "updated_at": "2026-12-20T17:04:11Z"
}
```